`mcp_tool_reference` and `mcp_toolset_reference` let Claude's beta mid-conversation tool changes act on MCP connector tools. Either one goes in the `tool` field of a `tool_addition` or `tool_removal` block within a `role: "system"` message in the Messages API. `mcp_tool_reference` takes `server_name` and `name` and affects one MCP tool. `mcp_toolset_reference` takes `server_name` alone and affects the whole MCP toolset. The first form looks like this:

```json
{
  "type": "tool_removal",
  "tool": {
    "type": "mcp_tool_reference",
    "server_name": "tickets",
    "name": "close_ticket"
  }
}
```